`BadRequestError` heads a set of eight 4xx classes shared by the Claude Python and TypeScript SDKs. Python keeps them in the `anthropic` package, and TypeScript exposes them as properties of `Anthropic`.

| Class | Status |
| --- | --- |
| `BadRequestError` | 400 |
| `AuthenticationError` | 401 |
| `PermissionDeniedError` | 403 |
| `NotFoundError` | 404 |
| `ConflictError` | 409 |
| `ContentTooLargeError` | 413 |
| `UnprocessableEntityError` | 422 |
| `RateLimitError` | 429 |

The 404 class, for instance, is written `anthropic.NotFoundError` in Python and `Anthropic.NotFoundError` in TypeScript.